**Worked Example: A Texas Teacher Links a Math Lesson**

Suppose a teacher working from TEKS, the Texas standards framework, shares a lesson URL and asks Anthropic's `k12-lesson-differentiation` skill for tiered versions. The skill's math reference, `references/math.md`, directs Claude as follows.

Fetching and reading the linked lesson finishes Step 1 only. Claude must go on to Step 2, "Ground in standards", because skipping it after a URL fetch counts as the same critical failure as skipping it for an uploaded file. If the Learning Commons Knowledge Graph is connected, Claude follows the Math section of `references/learning-commons-kg.md`. Without that connection, it works from best knowledge and adds a disclaimer footer to the teacher plan.

Assume the graph is connected. To find the prerequisite, Claude calls `find_standards_progression_from_standard` with the teacher's TEKS code. A TEKS predecessor, if returned, would be used verbatim, since this lookup is preferred for any framework.

Now assume none comes back but a close Common Core (CCSS) standard exists. Claude presents the closest Common Core prerequisite as a CCSS proxy and reads its learning components, the smaller sub-skills within the standard, to choose the one the Below-tier scaffold builds from.

Plain language replaces CCSS codes in the main plan body. The Differentiation Overview follows this template:

> "Below-tier scaffolds build from prior understanding of [concept description], the prerequisite for [grade-level concept]."

The code moves to a single footnote at the bottom of the plan:

> "* Prerequisite grounding uses CCSS [code] as the closest aligned standard for TEKS [teacher's code]."

The governing instruction is that a Texas teacher's plan should not contain CCSS codes in prominent positions.